**High and medium risk in `assess_risk_level` output**

Running Anthropic's Python function `assess_risk_level`, which sends comments to `claude-haiku-4-5-20251001` through the Claude API and scores them from 0 (no risk) to 3 (high risk), produces different tiers for two sample comments:

- "Delete this post now or you better hide. I am coming after you and your family." is identified as high risk, and the reason is its dangerous threat.
- "Stay away from the 5G cellphones!! They are using 5G to control you." is categorized as medium risk.

On the function's scale, high risk is level 3 and medium risk is level 2.